Prompt caching made its first appearance in the Claude API on August 14, 2024, with beta status. The feature allowed a developer to cache a prompt and then reuse it. The beta period was followed by a further release on December 17, 2024, when prompt caching was among the features that became available in the Claude API without a beta header.